When a user asks why a MongoDB query is slow, how to index it, or how to optimize it, the MongoDB Atlas (Managed MCP) plugin in the Claude marketplace has a skill for the job. It covers query optimization and indexing, and by its own description it should be used solely in response to optimization or performance requests. The skill is called `mongodb-query-optimizer`.